When a request deletes an environment in the Claude API, it can carry a version string, a list of beta values and a workspace ID string as headers. These are sent as `anthropic-version`, `anthropic-beta` (an array of AnthropicBeta values) and `anthropic-workspace-id`, in that order of correspondence. All three are marked optional on the beta Delete Environment endpoint, `DELETE /v1/environments/{environment_id}`.